A consultant builds agents for three clients who reach Claude in different ways: one directly through Anthropic's API, one through AWS, and one through Google Cloud. Each has slow tools on MCP servers, and she wants to know where long calls can run in the background.

MCP Tasks on Claude Managed Agents lets an MCP server run a call as a background job for up to 24 hours while the agent keeps working. As announced on December 9, 2026, it is in beta in three places: the Claude API, Claude Platform on AWS, and Claude Models on Google Cloud (Anthropic managed).

She should match each client's setup against those exact offerings. Availability also applies to eligible models only, so the model each client uses matters too. On the server side, the feature works with MCP servers that support the MCP Tasks extension and protocol version 2026-07-28.